**Defensive coding question: on a Claude Managed Agents stream, can a message's preview start twice, or can a late fragment show up after the final message?**

Neither happens on a single connection. Claude Managed Agents (beta) guarantees that a stream connection emits at most one `event_start`, the event announcing a preview, for each `event_id`. It also guarantees that the buffered event, such as the complete `agent.message`, is the last thing that connection delivers for that `id`.

You can therefore drop your accumulated preview as soon as the buffered event arrives, with no trailing `event_delta` to recreate it. Both guarantees are stated per connection, so apply them to each stream you open.